**Log lines next to a decision break a Claude Code hook**

A non-async hook that emits JSON log records to stdout and then its decision object will hit a parse failure in Claude Code. The trigger is several independently parseable lines, opening with `{` and closing with `}`, where at least one is a JSON output object setting a field. Without such a line, the same stream is merely plain text. The remedy is to leave the decision alone on stdout:

```bash
echo '{"continue": false}'
exit 0
```